Capital letters and dots are not allowed when naming an Enterprise Frontier Safeguards (EFS) bucket: `team-efs-store` fits, while `Team.EFS` fails the `BucketName` pattern `^[a-z0-9][a-z0-9-]{1,61}[a-z0-9]$` in the CloudFormation template. A second easy slip concerns which organization is meant. Every time Anthropic assumes one of the stack's roles, the role demands an external id built from the Anthropic organization id. That id, copied exactly as given and never swapped for the AWS Organizations id, goes in `OrganizationId`.